**Four thousand tokens seemed like plenty**

"A recap can't need more than 4,096 tokens," reasoned the PHP developer of a property-management helpdesk. Then the longest tenant conversations started returning no recap at all on Claude Opus 5.6.

The helpdesk uses compaction, the Claude Platform beta feature that summarizes a conversation. Anthropic tested it with the limit at 4,096 and found that Claude Opus 5.6 often returned no summary for a long conversation. Its summaries also ran longer than those of Claude Opus 5.5.

Raise the limit to at least 16,000, or to at least 64,000 with streaming at `xhigh` or `max` effort. The parameter is `max_tokens`, but its spelling varies by SDK:

| SDK language | Name |
| --- | --- |
| Java, PHP | `maxTokens` |
| C#, Go | `MaxTokens` |

For on-demand compaction, set it on the summary request. For token-threshold compaction, set it on every request that enables compaction.